**Q: I figured the "Join Meeting" button in the Zoom plugin's sample Team Chat bot just has the join URL as its value. Is that how it's set up?**

It isn't. In the sample bot from the Zoom plugin in Anthropic's knowledge-work-plugins repository, the button's value is a string built from the meeting's ID, and the join URL appears separately in the message's `fields` element. Buttons live in an `actions` element, and each one has `text`, `value` and `style`:

```javascript
{
  type: 'actions',
  items: [
    { text: 'Join Meeting', value: `join_${meetingData.id}`, style: 'Primary' },
    { text: 'Share Link', value: `share_${meetingData.id}`, style: 'Default' }
  ]
}
```

"Join Meeting" uses the value `join_${meetingData.id}` with style `Primary`, and "Share Link" uses `share_${meetingData.id}` with style `Default`. Here `meetingData` is the parsed JSON response from the call that created the meeting.